**Worked example: a 400 error and a token question after moving to Claude Sonnet 5.6**

Suppose a developer maintains an app that calls Anthropic's Messages API with Claude Sonnet 5.5. Its requests set `thinking.type` to `between_tools`, a value that skips up-front thinking, meaning the reasoning Claude does before answering. The developer edits only the model ID, so these fields now go out with each request:

```json
{
  "model": "claude-sonnet-5-6",
  "thinking": { "type": "between_tools" }
}
```

**First problem: the requests fail.** Every one of these calls comes back with a 400 error. Anthropic documented this behavior on December 21, 2026: on Claude Sonnet 5.6, any request that sets `thinking.type` to `between_tools` gets that error. The model always has thinking on, and it cannot be disabled.

The fix Anthropic recommends is the value `adaptive`, which should have been set before the switch. The developer corrects the field:

```json
{
  "thinking": { "type": "adaptive" }
}
```

From this point, Claude Sonnet 5.6 chooses how much reasoning to do ahead of each answer.

**Second problem: the developer wants to use fewer tokens.** Thinking is billed as output tokens, so the reasoning that Claude Sonnet 5.6 performs adds to the output tokens the app pays for. Going back to `between_tools` would only bring back the 400 error. Anthropic's advice for this situation is to use a different field, `output_config.effort`, and select a lower effort level. The developer leaves `thinking.type` on `adaptive` and lowers the effort level.